**Starting KYC screening from an onboarding packet**

In the Claude marketplace's Operations plugin, know-your-customer (KYC) screening begins by converting an onboarding packet into structured data. The packet may come from an investor or from a client. Five kinds of field come out of this parsing: identity, ownership, control, source of funds, and document inventory. The skill that does this work, and that is meant to run first in the screening, is named `kyc-doc-parse`.